A warehouse supervisor is moving all stock to a new building over one weekend. His director stops him in the corridor and asks for a written account of what might fail and what he plans to do about it.

The Operations plugin, available in the Claude plugin marketplace on claude.com, has a skill called `risk-assessment` that suits the request. Its stated purpose has three parts: to identify, assess, and mitigate operational risks. Those parts cover finding the possible failures, weighing them, and reducing them.

The skill's trigger phrases include "what are the risks", "risk assessment", "risk register", and "what could go wrong". Two are plain questions and two are the formal names of the work, so either style serves. Once the Operations plugin is added to Claude, the supervisor might describe the move and ask, "What could go wrong?", or request a "risk register" for his director.